**Three ways a turn can end**

A turn in Claude Code may be cut short by an API error, and hooks that should react to that case go under `StopFailure`. It may instead be ended by an interrupt, which for the main conversation triggers the `Interrupt` event. The ordinary ending, where Claude completes its response, has the shortest name: `Stop`. Pick the event by the ending you want your command to respond to.